Code Mode, the experimental Claude Code option in which Claude writes JavaScript to call tools, is illustrated in Anthropic's November 12, 2026 changelog entry with a Slack example. A user asks how many messages are in a Slack thread, and Claude gets back a number instead of the whole thread. The example shows the code returning only the part that Claude needs to read. Supported models are Claude Opus 5.5, Claude Sonnet 5.5, Claude Haiku 5.5, and Claude Fable 5.2.